**Python error-handling chain for `client.messages.create(...)`**

In the Claude API Python SDK, `anthropic.NotFoundError` comes first and handles 404s such as a bad model ID. `anthropic.RateLimitError` follows for 429, where the code backs off and retries. `anthropic.APIStatusError` takes any other non-2xx response and exposes `e.status_code` and `e.message`. `anthropic.APIConnectionError` closes the chain for network failures before a response.

```python
try:
    msg = client.messages.create(...)
except anthropic.NotFoundError as e:
    ...
except anthropic.RateLimitError as e:
    ...
except anthropic.APIStatusError as e:
    print(e.status_code, e.message)
except anthropic.APIConnectionError as e:
    ...
```